When estimating what a large Claude batch will cost with cached prompts, assuming that every request reads from the cache would be too optimistic. Depending on how traffic flows, typical experience spans a low of 30 percent and a high of 98 percent. Nothing fixes the outcome in advance, because caching for batched requests is best-effort. Those two numbers describe the usual prompt cache hit rate in the Message Batches API.